Changing the `name` of an `anthropic_service_account` is not an in-place edit: the Anthropic Terraform provider replaces the account. That causes trouble when a federation rule targets it, because the Claude API won't archive an account in that state. The replacement needs to be created ahead of the old account's removal, which is the purpose of setting `lifecycle { create_before_destroy = true }` on the resource.